**A stray character can keep a provided MCP server out of Claude Code**

An invisible formatting character or a control character hidden in any key or value is enough for Claude Code to drop an MCP server entry that an organization provides. So is a server name containing anything other than letters, numbers, hyphens, and underscores. The user can read a notice about the drop through `/status`, while valid entries load normally. These character rules apply to entries under the `managedMcpServers` managed setting, supported from Claude Code v2.1.259.